A Claude Enterprise MCP tunnel does not authenticate callers. It carries Claude's requests from claude.ai to private Model Context Protocol (MCP) servers, and the best practice is to require OAuth authentication on each of those servers. When the organization's authorization server is private as well, OAuth sign-in can be set up through the tunnel.